**Accepting grants without built-in `typ`, `agent_id` and `resource` checks**

An authorization server that can't check `typ`, `agent_id`, or `resource` normally must not accept the workload authorization grants that a self-hosted Claude Managed Agents deployment signs. One open-source server lacks those three checks and is still allowed, because a dedicated guide compensates for them. Its administrator follows that guide in place of the general trust steps, apart from the final handoff of details to the operator. The server is Keycloak, and the guide is "Set up Keycloak for workload authorization grants".